Implementation and interoperability are two success criteria of the Skills Over MCP Working Group, in addition to its specification criterion. Implementation means SDK and host implementations that pass the applicable conformance scenarios. Interoperability means independent Model Context Protocol (MCP) servers and clients that discover and load skills consistently, where skills are structured instructions for agent workflows.